The `policies` array of a `group_visibility_updated` activity, returned by `GET /v1/compliance/activities` in the Claude Compliance API, describes an RBAC group's visibility policy after an update. Each entry has two fields. `visibility_type` is the visibility facet that the entry grants: `"discover"`, `"share_with"`, `"view_members"` or `"unspecified"`. `audience` is who receives that facet: `"everyone"`, `"members"`, `"none"` or `"unspecified"`.

```json
{
  "visibility_type": "discover",
  "audience": "everyone"
}
```